One question from a user can mean two round trips to Claude. Take "What should I pack for Lands End today?" sent to `claude-opus-5-6` with a `get_weather` tool. In this example the first trip comes back with a call to that tool and no packing advice. Your code then assembles a follow-up from that response, and the advice arrives on the second trip. This two-request pattern is the tool loop of the Claude Messages API, which takes a conversation and returns Claude's next message each time.